`agent_toolset_20260401` is the type of the entry in the thread agent's `tools` array in the sample response of List Session Threads, from the Claude API's beta Managed Agents API on Amazon Bedrock. The entry has a `configs` array, empty in the sample, and a `default_config` object that is enabled and uses the `always_ask` permission policy.

```json
"tools": [
  {
    "configs": [],
    "default_config": {
      "enabled": true,
      "permission_policy": {
        "type": "always_ask"
      }
    },
    "type": "agent_toolset_20260401"
  }
]
```